Authenticating a Managed Agents session update against `claude.googleapis.com` relies on Google credentials rather than an Anthropic API key. On Google Cloud (Anthropic managed), the curl request for the beta Update Session operation (`POST /v1/sessions/{session_id}`) fetches an access token as the command runs and sends it as `-H "Authorization: Bearer $(gcloud auth application-default print-access-token)"`. The token is drawn from Google application default credentials by way of the `gcloud` command-line tool.